Hana runs an MCP server for a library catalog that has answered clients on an older protocol revision for a year. She wants it to start giving Claude packaged cataloging instructions without cutting off the clients already connected.

Skills over MCP, which lets an MCP server give Claude skills through the MCP Skills extension, has a protocol requirement. The server must serve MCP revision 2026-07-28 over Streamable HTTP, or over stdio for Claude Code. Hana wants her skills to reach Claude chats through a connector as well, so she uses Streamable HTTP.

The new revision comes in addition to the old ones: her server keeps answering `initialize` for the earlier revisions that it already serves. After a connector starts to serve revision 2026-07-28, its skills can take a day to show, so an empty list on the first afternoon is not necessarily a fault.